Some organizations have to go through Anthropic support, not the Claude Console, to get an OAuth app for Sign in with Claude reviewed. This holds for the first submission of the app and for later changes that need review. The deciding condition in the current beta is the location of the organization's default workspace: if it's in the EU, the Console can't submit the review.